**Which proxy settings a Helm values file can tune**

Operators running an MCP tunnel for Claude Platform on Kubernetes can tune the tunnel's proxy from `values.yaml`; the feature is in research preview. Typical changes are the log level (`log_level`), the permitted upstream IPs (`upstream.allowed_ips`) and upstream TLS (`upstream.tls`). An attempt to override the listen address or the certificate and key file paths does nothing, because the Anthropic Helm chart fixes `listen_addr`, `tls.cert_file` and `tls.key_file` on every install. The tunable fields are written under `gateway.config`, whose contents the chart forwards into the proxy's configuration file.